Claude Mythos Preview is the only model that separates the Claude API from three other platforms when it comes to summarizing a conversation on request. The Claude API lists it. Microsoft Foundry hosted on Anthropic and both the Anthropic managed and Google managed versions of Claude Models on Google Cloud do not. Every other model on the Claude API's list, such as Claude Opus 5.6 or Claude Haiku 5.5, is supported on all three for this Messages API beta, on-demand compaction.